**My Managed Agents workflow has a few hundred documents to get through, yet new threads appear only as old ones finish. Is it stuck?**

That pattern matches the concurrency limit. A dynamic workflow run in Claude Managed Agents (beta) can currently have 64 threads working at the same time, where a thread is one agent's isolated event stream and conversation history. With 64 at work, the run holds off on creating another until one of them finishes, so a large job moves forward as slots free up. The server sets this limit, and your code can't change it. Avoid hard-coding 64 into monitoring or time estimates, because it is today's value and the API makes no promise about the number.